**Calling an older Claude model on Agent Platform**

An application that still runs on a Claude model older than 4.6 through Claude Models on Google Cloud (Google managed) passes a dated model ID, with the date attached by `@`.

| Model | Marked deprecated | ID |
| --- | --- | --- |
| Claude Haiku 4.5 | No | `claude-haiku-4-5@20251001` |
| Claude Opus 4.5 | Yes | `claude-opus-4-5@20251101` |
| Claude Opus 4.1 | Yes | `claude-opus-4-1@20250805` |
| Claude Opus 4 | Yes | `claude-opus-4@20250514` |
| Claude Sonnet 4 | Yes | `claude-sonnet-4@20250514` |

Claude Opus 4 and Claude Sonnet 4 share the same suffix, `@20250514`.